**Q: I'm new to server admin. I edited our SSH server's settings so Cowork can keep connecting next year. Do I just restart it now?**

Run this command first:

```bash
sshd -t
```

An SSH server won't start with settings that it doesn't support, so restarting straight after an edit could leave the server down. Running `sshd -t` before the restart is the precaution against that.

The update matters because, beginning January 4, 2027, the shell commands Claude runs in a Cowork task might not connect to a server that supports only finite field Diffie-Hellman key exchange or DSA keys. Make the changes, run `sshd -t`, and restart the server afterward.